**Question:** My team works in a few European languages. Outside English, where is Claude particularly strong?

**Answer:** Portuguese, French, and German are among the languages other than English that Anthropic's Claude is especially good at. English remains its best language because of its training data, but if your team writes or translates in Portuguese, French, or German, those are languages where Claude does especially well. Claude knows more than a dozen languages in total and can translate between them, though with varying degrees of success.